Nadia builds a booking app for yoga studios on her own, and she hosts it on Railway. She does her coding in Claude Code and would like to handle the hosting side from the same place, without switching tools each time something has to ship or something breaks.

The Railway plugin, listed on the Claude plugin marketplace, is made for that. It supplies two things: Railway agent skills and a hosted MCP server. The listing says these are for deploying, configuring, monitoring and troubleshooting apps and infrastructure on Railway from Claude Code. Once the plugin is installed, Nadia writes what she wants in natural language, for example "Deploy my app to Railway", and Claude manages her Railway infrastructure from that request.